New to Zoom development, Marcus has been asked to add video sessions to an online course platform. He is unsure what to learn first: how meetings get created, or how they are displayed inside the platform.

The Zoom plugin for Claude, a partner-built plugin in Anthropic's knowledge-work-plugins repository, sets an order. Its guide "Meeting Links vs Embedding (REST `join_url` vs Meeting SDK)" lists two skills for this use case:

1. `zoom-rest-api`, to create meetings and understand what `join_url` is.
2. `zoom-meeting-sdk`, to embed meetings correctly.

Marcus therefore begins with `zoom-rest-api`, which covers `join_url`, the meeting link used to send people to the Zoom client or Zoom web client. He then moves to `zoom-meeting-sdk` for embedding. The guide warns that treating the REST `join_url` as a way to join via the SDK is a common mistake.